Claude Opus 5.6 should not inherit an effort level from an earlier Opus model without a retest. Effort controls token spending, and a given level does not yield the same amount of thinking on Claude Opus 5.6 as on Claude Opus 5.5. The default has moved too: Claude Opus 5.6 defaults to `medium`, one level below the `high` default of Claude Opus 5 and earlier Opus models.